Neither approved nor rejected: that is how a brewery's batch-logging plugin came back from its automatic check. The developer reread every file and found nothing suspicious, so he is unsure whether to wait, edit or escalate.

The Plugins API on Claude Platform reports this outcome as a content scan that is `completed` with `unknown`. Because the result is neither `pass` nor `warn`, the version counts as blocked unless he knows content scanning is off.

His first action is to store a new version. For an organization-owned plugin in a `manual` marketplace, he uploads it through the API. For a plugin in a marketplace synchronized from Git, he changes the files in the repository, and the next synchronization stores the version. He then reads the new version's scan. If that one also reads `unknown` and he has nothing to change in the files, he contacts support.